"Can the admin credential we already have feed both tabs?" asks the developer of a dental-lab software company's internal Claude overview. One tab shows recent events, and the other shows organization details.

On the Claude Platform Compliance API, a Console Admin API key (`sk-ant-admin01-...`) can cover the first tab at most. It reads the Activity Feed, `GET /v1/compliance/activities`, if it was created while the Compliance API was enabled for the organization. A key created while the API was not enabled lacks the `read:compliance_activities` scope, the permission behind that feed, and gets a 403.

The second tab is out of reach whenever the key was made. A key from the Admin keys page in the Claude Console can't hold `read:compliance_org_data`, so it can't read organization metadata. That tab calls for a new Compliance Access Key (`sk-ant-api01-...`) with `read:compliance_org_data` selected.